The Meeting SDK Unreal 5-Minute Preflight Runbook is a checklist file in the partner-built Zoom plugin of Anthropic's knowledge-work-plugins repository on GitHub. Inside the plugin it sits at `skills/meeting-sdk/unreal/RUNBOOK.md`. It is meant to be worked through before deep debugging of a Zoom Meeting SDK integration in Unreal. The runbook describes itself as an operational convention that is recommended, not a required skill file. The entrypoint of the skill is `SKILL.md`.